A single pass-rate is the share of eval cases that an app passed, with every kind of case pooled together. It is the wrong summary for a Claude app eval whose dataset has labeled positive and negative cases, and the dataset should have both. With those labels in place, grading should stay broken out into separate metrics instead of being collapsed into that one number.